Turning the many events of a Claude Messages API stream into one finished `Message` object is something the Anthropic SDKs provide a helper for. Java and PHP developers use `MessageAccumulator`. Go has `message.Accumulate()`, Rust has `.accumulate()`, and Ruby exposes `stream.accumulated_message`. C# gathers the events with `.Aggregate()`. In TypeScript the call is `stream.finalMessage()`, and its Python counterpart is `stream.get_final_message()`.